**Q: Retrying on `max_tokens` works in our Java service. Can I copy that pattern to C# with `SetParams()`?**

That pattern doesn't carry over. The Claude API's C# SDK tool runner, a beta helper that loops through tool calls for you, decides whether to continue based on the stop reason, the value that says why a response ended. Only three stop reasons keep it going: `tool_use`, `pause_turn`, and `compaction`. After any other one, including `max_tokens`, the C# runner exits, and changing its state during that turn doesn't prevent the exit.

Make state changes only when the stop reason is `tool_use`. A guard at the top of the loop body enforces this:

```csharp
await foreach (var message in runner)
{
    if (message.StopReason != "tool_use")
    {
        continue;
    }
    // Change state only below this point.
}
```